A technical writer keeps an onboarding guide that explains who holds which role in the Model Context Protocol (MCP) project. She hears that a proposal about leadership was accepted and fears that her description of the roles is now out of date.

The proposal is SEP-2085, Governance Succession and Amendment Procedures, created 2025-12-05 and now Final. It adds new procedures without modifying existing governance structures, and for that reason it states that no backward compatibility concerns exist. Nothing in it forces her to rewrite the existing roles. She can add two short entries: one on how a departing Lead Maintainer is succeeded, and one on how governance amendments are proposed by Lead Maintainers and approved by two-thirds of all Core Maintainers.

This holds for SEP-2085 alone. It is a historical record and does not show changes made after it was finalized.